Two missing inputs limit how losses can be put in dollars on a plant's morning report. Lacking a standard cost, scrap appears as a unit count with a note that pricing was not possible. Lacking a downtime cost rate, only scrap gets a price and downtime is declared unpriced. Both fallbacks are what Claude does under `daily-production-report`, a skill in Anthropic's Claude for Manufacturing plugin.